**Personal always beats project when names collide in Claude Code, correct? That's what happened with my skill.**

That holds for skills but not for subagents. Assuming your organization hasn't deployed a version through managed settings, which would be used over both, the ranking is:

- **Skills:** your personal skill is used over the project's skill of the same name.
- **Subagents** (isolated workers with their own context): the project's subagent is used over your personal one of the same name.

Skills that come from a plugin, a package that distributes Claude Code features, avoid the collision. A plugin skill is prefixed with the plugin's name, so you can use both it and your own skill.